A clinical researcher named Tomás has never used an AI model for anything beyond a quick question. His department head suggested he get some training, and he worries that any course will assume he already writes code or knows how language models work.

The Claude Academy course AI Fluency for Scientists (beta) was made for people in his position. Its audience is working scientists in the life sciences, and that covers bench, computational and clinical scientists alike. No AI experience is needed to take it. Tomás can start from the first lesson without background reading, and a bioinformatician or a wet-lab colleague down the hall would fit the intended audience just as well as he does.